A `single-loop/` folder in an agent repo holds the notes from a subagent migration carried out with Claude Code. The skill that writes them has no framework requirement, since it works by reading the orchestration code the repo already contains. That skill is single-agent-loop, distributed in Anthropic's single agent loop kit on GitHub at anthropics/single-agent-loop-kit.